A solo developer keeps pasting files between a chat window and his editor, and asks why small edits to a big project feel harder than writing something new. Brendan MacLean met the same limit in his early experiments with Claude.ai in the browser on Skyline, the MacCoss Lab's protein analysis software. He would describe a problem, get a response and copy a whole C# file back into the project. That kept him to contained problems he could describe without any reference to project code. "It became very laborious once changes became more incremental," he says. Each session felt like starting from scratch, because Claude.ai had no understanding of what Skyline was, how its components related, or what 17 years of development had established. He later moved to Claude Code with recorded context.